**Callback with an unknown `state` or bad `iss`**

*Every OAuth failure should go back to the client's redirect URI, right? My callback for connector sign-up with Claude received a `state` I can't find, and I was going to redirect to Claude with an error.*

Not this one. In connector sign-up with Claude (beta), the `state` on your sign-in request to `auth.claude.com` is the random value under which you saved Claude's authorization request, and you use it to find that request when the person returns. If the returned `state` corresponds to no saved request and no flow that your product started, send the browser to an error page on your own site. Do the same when the callback's `iss` is absent or incorrect. In neither case should you redirect to Claude's `redirect_uri`.